**`InvalidParamsError` for MCP prompts and pagination**

`InvalidParamsError` (JSON-RPC code `-32602`) is not limited to tools in version 2026-07-28 of the Model Context Protocol (MCP). For prompts, it is returned for an unknown prompt name or missing required arguments. For pagination, it is returned for invalid or expired cursor values, a cursor being the opaque token that represents a pagination position.

```json
{ "code": -32602, "message": "Unknown prompt: invalid_prompt_name" }
```

```json
{ "code": -32602, "message": "Invalid cursor" }
```